An upload form on a city-council minutes search tool accepts bundles of up to 700,000 words. The developer chose that ceiling while using Claude Opus 4.6 and plans to keep it after moving to Claude Opus 5.6, since both models list a 1M-token context window.

Equal token counts do not mean equal word counts. A tokenizer is what divides text into tokens, and the current Claude tokenizer was introduced with Claude Opus 4.7. On it, 1M tokens is roughly 555k words, or about 2.5M Unicode characters. Models before Claude Opus 4.7, Claude Opus 4.6 among them, fit about 750k words into 1M tokens.

A 700,000-word bundle sits under the older estimate but well over the newer one. For models on the current tokenizer, the form's ceiling should drop below roughly 555k words. Both figures are approximations, so some margin is sensible.